The comps-analysis skill in Anthropic's anthropics/financial-services repository divides spreadsheet columns into those that need summary statistics and those that do not. Comparable metrics need them: Revenue Growth %, Gross Margin %, EBITDA Margin %, EPS (earnings per share), EV/Revenue, EV/EBITDA, P/E, Dividend Yield % and Beta, where EV is enterprise value. Size metrics do not. Revenue, EBITDA and Net Income vary with company scale, and Market Cap and Enterprise Value are not comparable across different-sized companies.